**Why does my pointer glow fade when I stop moving the mouse?**

*I copied a light-under-the-cursor shader into my Claude Code mod. Works nicely, but if I leave the mouse still, the light disappears. Bug?*

That's expected. In a backdrop shader, a mouse that rests for half a second is treated as lifted. A loop over `pointers` visits the mouse, every finger, and each lifted pointer for one more second. Each pointer carries `at` (its position), `age`, `down`, and `gone`, which counts from 0 to 1 after the lift. A glow that multiplies by `1 - pointer.gone` therefore fades:

```typescript
for (const pointer of pointers) {
  const fade = min(pointer.age * 4, 1) * (1 - pointer.gone)
}
```

Import `pointers` from `claude-code/shader`. Shader backdrops run in the Desktop app's Code tab on Claude Code v2.1.326 or later.